**What happens to an email once the urgent-support action flags it?**

It gets a label and then a star. In the email-agent demo from anthropics/claude-agent-sdk-demos, the "Label Urgent Customer Support Emails" action is a one-click TypeScript handler that filters recent support mail down to an `urgentEmails` list. It loops over that list and makes two awaited calls per email on its `context` object, both taking the email's `message_id`:

```typescript
for (const email of urgentEmails) {
  await context.addLabel(email.message_id, "URGENT");
  await context.starEmail(email.message_id);
}
```

`addLabel` applies the label "URGENT", and `starEmail` follows it. Because both calls are awaited inside the loop, the handler finishes one email before starting the next. To use a different label name, change the second argument of `addLabel`.